**Q: We use both an MDM profile and a bootstrap server with Claude Desktop. When both exist, which one wins?**

The bootstrap response does. Once a response from your bootstrap server (the HTTPS endpoint that returns per-user configuration) is available, it is the effective configuration. For any key the server is permitted to set, Claude Desktop doesn't consult MDM at all.

The MDM profile's job is to supply the trust anchor: `bootstrapUrl`, optionally `bootstrapOidc` or `bootstrapHeaders`/`bootstrapHeadersHelper`, and the `bootstrapEnabled` opt-out. So don't think of the two as merged layers. A bootstrap-settable key left out of the response counts as unset rather than falling back to the profile.